"If our analysts paste strategy drafts into this assistant, does the vendor use them to train its model?" A head of strategy at a consumer goods company puts that question to her team before approving a rollout.

Anthropic addressed it when it announced the Claude Enterprise plan on September 10, 2024. The company stated that customers' data is protected and wrote: "We do not train Claude on your conversations and content." The statement covers both the conversations that people have with Claude and the content involved. Anthropic paired this commitment with its claim that the plan makes an organization's knowledge easier to share and reuse, so that teams can bring their internal material to Claude while it stays protected.